**How to draft a grant report with /grant-reporting in Claude for Nonprofits**

Claude for Nonprofits is a plugin of skills used in Claude Cowork. Its `/grant-reporting` skill prepares the report you owe a funder once you have put a grant to work.

**1. Gather four things.**

- The funder's report form or template
- Your award letter or grant agreement
- Your outcomes for the reporting period
- Your spending by budget line

**2. Ask for the draft.** Share those documents and adapt this prompt, replacing the bracketed word with the funder's name:

> We owe [funder] a report on our grant. Can you draft it using their form, show the source of every figure, and leave a placeholder where a number is missing? I'll write the reason for any line where we spent more than we planned.

**3. Read what comes back.** The draft follows the funder's form, and every figure in it has a source. A placeholder is a bracketed marker standing in for a figure or an explanation that your documents don't contain.

**4. Check the numbers.** Compare the figures in the draft with your program records and your financial records, and make sure that they match.

**5. Fill the placeholders yourself.** Add each missing figure, and write each missing explanation in your own words.

**6. Talk to your program officer first if the news is mixed.** When a result fell short or a budget line ran over, have that conversation before the report goes in.

**7. Submit.** Claude supplies the draft. Adding the remaining figures and explanations and submitting the report are your steps.